**I use an Admin API key in `x-api-key` for other Claude organization tasks. Will it at least let me list WIF service accounts?**

No. The Workload Identity Federation (WIF) endpoints for service accounts, federation issuers and federation rules do not accept Admin API keys, and that applies to reads as well as writes. They share the `/v1/organizations` prefix with the rest of the Admin API, but they require an OAuth bearer token with the `org:admin` scope.

With the latest `ant` CLI, you can obtain one interactively:

```bash
unset ANTHROPIC_API_KEY

ant auth login --profile admin --admin
export ANTHROPIC_AUTH_TOKEN=$(ant auth print-credentials \
  --profile admin --access-token)
```

Unsetting `ANTHROPIC_API_KEY` matters because the SDK and CLI use the key in place of the token while it is set. This sign-in also makes `admin` the CLI's active profile.